`--agent`, combined with `--bg`, makes a subagent you have defined the main agent of a Claude Code background session (a session that runs without a terminal and appears in agent view, a research preview):

```bash
claude --agent code-reviewer --bg "address review comments on PR 1234"
```

The name must match one of your subagents. Otherwise the launch fails in a slightly misleading way: Claude Code prints a `no agent named` warning and still reports the session as backgrounded, yet the session exits immediately with an `--agent '<name>' not found` error.